**`list-keys` supplies the ID that a revocation needs**

`list-keys` is the `cma-server-admin` subcommand for looking up the ID of an old environment key on a self-hosted Claude Managed Agents server. It runs with `-base-url` (the server's address), `-env` (the environment's ID) and `-key-file`. Pass the ID that you find to `revoke-key`, but wait until no worker uses the key, because a worker on a revoked key gets a `401` error and gives up its session.

```bash
echo "$ANTHROPIC_API_KEY" | ./cma-server-admin revoke-key \
  -base-url http://127.0.0.1:8400 -env env_01595EKxaaTTGwwY3kyXdtbs \
  -key-id etok_01AbCdEfGhIjKlMnOpQrStUv -key-file -
```